Claude delivered statistically significant improvements on complex workflows requiring long-context reasoning when the legal AI company Harvey evaluated it, according to Anthropic's case study, which gives no model version. Long-context reasoning here means reasoning over extensive material such as lengthy legal documents. That performance was one reason Harvey added Claude to its platform. The other was Harvey's commitment to offering its customers choice.